A data scientist has changed two notebooks in Anthropic's anthropics/claude-cookbooks repository, and she wonders whether a review by Claude will also wander through neighboring files that she never touched. The repository's `notebook-review` command, which has Claude review Jupyter notebooks and Python scripts, addresses scope in its first instruction. The file `.claude/commands/notebook-review.md` says:

```markdown
**IMPORTANT**: Only review the files explicitly listed in the prompt above. Do not search for or review additional files.
```

That instruction has two parts. Claude is told to review only the files that the prompt lists explicitly, and it is told not to go looking for other files or to review them. If the prompt names her two notebooks, those two are the whole assignment. A Python script that she also wants checked has to be listed in the prompt as well.